**The judge's verdict format in the Claude Cookbook RAG guide**

The end-to-end evaluation in the Claude Cookbook guide "Retrieval augmented generation" (published July 2, 2024) uses a judge model, a second model that grades answers. For every question it compares the Generated Answer from the retrieval augmented generation (RAG) pipeline with a reference Correct Answer. Its reply is XML: a `<content>` element wraps an `<explanation>` of the reasoning and an `<is_correct>` value of `true` or `false`. Claude 3.5 Sonnet was the judge in the recorded run.

```xml
<content>
<explanation>The Generated Answer is correct. ...</explanation>
<is_correct>true</is_correct>
</content>
```